**Our team runs on Google Cloud. What's the easiest way to point Claude Code at Google Cloud's Agent Platform?**

Let the wizard do it. `/setup-vertex` steps you interactively through authentication, project, region, and model pins for Google Cloud's Agent Platform. First-time users of the platform can reach that wizard from the Claude Code login screen too.

Don't be surprised if the command is missing from the `/` menu. Claude Code hides it there until `CLAUDE_CODE_USE_VERTEX=1` is set in your environment. While it's hidden it still works, as long as you type `/setup-vertex` out in full.